How disruptive will the switch be? Ingrid, a Primary Owner on Claude Enterprise, has to size the rollout before she applies the unified HIPAA configuration, the irreversible organization setting that widens what a Business Associate Agreement with Anthropic can cover. The effort depends on the starting point:

- **Chat-only configuration:** many settings turn off, and some features become unavailable.
- **Claude Code and Cowork (local mode) configuration:** the fewest changes. Existing coverage is kept, and no feature usable today becomes unavailable. Up to four kinds of settings turn off, only if they're on, and an Owner can restore them in Organization settings.
- **HIPAA not enabled:** all the chat-only changes, plus the limits that come with enabling HIPAA.
- **Zero data retention (ZDR) for Claude Code:** extra steps. The account team helps replace ZDR first, and then the chat-only changes apply.